Claude API, Amazon Bedrock, Claude Platform on AWS, and Claude Models on Google Cloud (Anthropic managed) are the four platforms that offer session threads, the separate threads in which each agent of a Claude Managed Agents multiagent session works. The status is beta on all four platforms, and the required beta header is `managed-agents-2026-04-01`.